**Deleting a setting to unblock an upgrade**

Sometimes an upgrade of self-hosted Claude Managed Agents needs one removal from your configuration. Your settings, which on Kubernetes sit in the server values file beneath `server.config`, can include an entry that doesn't exist in the release being started. Take out the entry and repeat the command that you ran, unchanged. The log tells you which one to remove, in a message containing `has invalid keys`, for example `'server' has invalid keys: {setting}`.